**Q: Web search doesn't work in my Claude Code CLI on Amazon Bedrock. Misconfiguration, or is it a provider thing?**

It's the provider. Web search depends on a server-side capability that not every provider exposes, and it is unavailable on Amazon Bedrock, including the Mantle endpoint.

In the Claude Code CLI, web search is available with a Claude subscription, the Anthropic Console, Claude Platform on AWS, Google Cloud (Anthropic managed), and Microsoft Foundry.

Google Cloud (Google managed), formerly Vertex AI, supports it partially: web search is available there only for Opus 4, Sonnet 4, Haiku 4.5, and later models.

Claude Platform on AWS, where you buy through AWS Marketplace but call the Anthropic API, is a separate provider from Bedrock and does include web search.